**Q: Our study has some odd logistics, like an imaging core lab and an after-hours emergency line. Where would those go in a protocol from Anthropic's clinical-trial-protocol skill?**

Both fit in Section 10.13, Additional Considerations, which the skill in the anthropics/healthcare repository sets at 20-40 lines. It holds study-specific operational details not covered elsewhere, such as biospecimen handling, imaging core lab procedures or centralized assessments.

If applicable, it also covers emergency procedures: 24/7 contact information for the study team, emergency unblinding procedures, and management of medical emergencies related to the intervention. A last part specifies any special equipment, facilities or certifications the study requires. The skill's example of such a requirement reads, "Sites must have capability for 24-hour monitoring for first infusion."